Through a newly created Datadog connector in Claude Tag, Claude cannot reach Datadog's management routes for keys, users, integrations, or log configuration. What it can reach are the read and query routes, namely queries for metrics, logs, traces, and RUM, plus incident search, service definitions, hosts, events, notebooks, SLOs, dashboards, downtimes, and monitors. The boundary comes from the path prefixes that the connector is created with, which an admin can edit to narrow access or allow another route.